**If a bid doesn't mention tooling at all, I'd guess tooling_price is just recorded as 0 in claude-for-manufacturing. Correct?**

Not correct. On the supplier bid record in the claude-for-manufacturing plugin's supplier-bid contract, `tooling_price` holds one-time tooling or NRE as stated. It is `0` only when the supplier wrote that none is needed, and then `tooling_note` quotes those words. A bid silent on tooling leaves the field null. Two related fields follow the supplier's statements in the same way. `tooling_in_unit_price` is true when the supplier folded tooling into the piece price, and null when the bid does not say. `tooling_ownership` records who owns the tooling at the end, as stated.